**We're a two-person team and don't want to build a sandbox or a page fetcher for our Claude API app. Is there an option where we don't execute anything?**

Server-executed tools fit this. They're the choice for web search, a code sandbox and web fetch, available as `web_search`, `code_execution` and `web_fetch`. Anthropic handles execution, so your application reads the results instead of producing them. You enable the tool in your request and never construct a `tool_result` block for it; the response shows what ran in `server_tool_use` blocks. Plan for two main exceptions: a `stop_reason: "pause_turn"` response, which you continue by re-sending the conversation with the paused response, and a turn that also calls a client tool, whose results you must return.